A contractor was handed a Zoom client ID, client secret and account ID by email and suspects one was copied wrongly. She would like to test them from a terminal, apart from any application code.

The Zoom plugin for Claude has a WebSockets runbook with a command that validates an S2S (server-to-server) token request:

```bash
curl -X POST "https://zoom.us/oauth/token" \
  -H "Authorization: Basic $(printf '%s:%s' "$ZOOM_CLIENT_ID" "$ZOOM_CLIENT_SECRET" | base64)" \
  -H "Content-Type: application/x-www-form-urlencoded" \
  -d "grant_type=account_credentials&account_id=$ZOOM_ACCOUNT_ID"
```

The `Authorization: Basic` header carries the client ID and secret, joined by a colon and base64-encoded. The body is form-encoded, as the `Content-Type` header declares, and it sets `grant_type` to `account_credentials` alongside the account ID. She sets the three environment variables first. The runbook expects the response to be JSON containing `access_token`.